"I installed the Design plugin, but what do I type to get my survey analyzed?" asks a museum's visitor-experience coordinator, who has a batch of exit-survey answers open in another window.

The answer is a slash command. In the Design plugin from Anthropic's anthropics/knowledge-work-plugins repository, the research-synthesis skill, which turns user research into themes, insights and recommendations, is invoked like this:

```
/research-synthesis $ARGUMENTS
```

`$ARGUMENTS` stands for whatever the coordinator supplies after the command name. The skill's argument hint describes what belongs there: "<research data, transcripts, or survey results>". She therefore types `/research-synthesis` and follows it with her exit-survey results. If she later interviews a few visitors in person, the same command takes those transcripts in the same position.